**Private key (PEM) field and JWK exports**

The **Private key (PEM)** field, part of the **OAuth 2.0 JWT bearer** credential type on a Claude Tag custom connector, needs a PEM-encoded RSA key with no passphrase. Identity providers such as Okta export the key as a JWK, a JSON object, by default, so convert it to PEM before pasting. The form doesn't check the key's format. A JWK pasted as-is, a PEM key that isn't RSA, or a key with a passphrase fails only when you save.